Chloe has a few good sample inputs for her nature-facts prompt stored as Python dictionaries. She wants to show them to Claude as models for more test data and has been wrapping them in tags by hand.

The Claude Cookbook notebook "Generate synthetic test data for your prompt template" (August 16, 2024) automates that step with the Python function `construct_example_block(variable_dict)`. It takes a dictionary that maps each variable, meaning a template placeholder, to its value, and returns an XML-formatted example. The dictionary `{'animal': 'cat', 'topic': 'movement patterns'}` becomes:

```xml
<example>
<variables>
<animal>
cat
</animal>
<topic>
movement patterns
</topic>
</variables>
</example>
```

Every tag and value sits on its own line. The keys become tag names, and the whole set is wrapped in `<variables>` and then `<example>`. Chloe calls the function once per dictionary.